`CLAUDE_CODE_SUBAGENT_MODEL_FORCE` is a Claude Code environment variable that, at `1`, forces one model onto subagents, teammates, and workflow agents. It changes the usual precedence, in which a model Claude passes at spawn time or a `model` field in the agent's definition outranks the default in `CLAUDE_CODE_SUBAGENT_MODEL`. The variable requires Claude Code v2.1.257 or later.

```bash
export CLAUDE_CODE_SUBAGENT_MODEL_FORCE=1
claude
```